After an acquisition, a vineyard-management company owns three codebases: one on the Claude API, one on Claude Platform on AWS and one on Google Cloud. All three send Claude Sonnet 4.6 or Claude Opus 4.6 a fixed reasoning allowance for harvest forecasts. The team asks which codebase can safely be left alone.

All three belong on the migration list. The allowance is extended thinking (`thinking.type: "enabled"` with `budget_tokens`), and for Claude Opus 4.6 and Claude Sonnet 4.6 it is marked deprecated on each platform that lists them: the Claude API, Amazon Bedrock (bedrock-runtime), Claude Platform on AWS, Claude Models on Google Cloud (Anthropic managed and Google managed) and Microsoft Foundry hosted on Anthropic.

The recommended alternative is adaptive thinking. To migrate, remove the budget, set the thinking type to `"adaptive"` and pick an effort level. Claude 4.7 and later models reject budget requests with a 400 error.